An online retailer runs its shopping assistant on Claude Opus 4.8 and sized its holiday season around a capacity commitment that it holds with Anthropic. The operations lead assumes that the arrangement will simply follow the traffic when the model ID changes to `claude-opus-5-6`.

That commitment is for Priority Tier, and the plan should not depend on it after the move. Teams with a commitment that migrate to Claude Opus 5.6 should plan capacity without Priority Tier. The step applies when the starting model is Claude Opus 4.8, Opus 4.7, Opus 4.6, Opus 4.5 or Opus 4.1.

For the retailer, the seasonal capacity plan needs to be redone with Priority Tier left out of the Claude Opus 5.6 share. Because its volume on the Claude API is heavy, it should also move that traffic to the new model gradually.